**An unrelated section in the results for "INC-2023-Q4-011"**

Two sections came back when a document was searched for the incident ID "INC-2023-Q4-011" in a RAG (retrieval-augmented generation) example from Claude Academy's "Building with the Claude API" course. One was about cybersecurity and held the ID. The other was a financial analysis with no reference to the incident anywhere in it. The retrieval method behind this mixed result was semantic search, which may surface sections that are semantically related even when the exact term is absent from them.